**Onboarding memo: joining a project that runs on Claude Haiku 5.5**

Welcome. Our product catalog pipeline extracts attributes from supplier descriptions with Claude Haiku 5.5, and this memo lists what to learn in your first week.

**Know the deployment options.** We call the Claude API with `claude-haiku-5-5`. The same model is offered on Microsoft Foundry, on Claude Platform on AWS, and on Claude Models on Google Cloud in both the Google managed and Anthropic managed forms, all under that ID. Amazon Bedrock uses `anthropic.claude-haiku-5-5`, and Amazon Bedrock (bedrock-runtime) uses `global.anthropic.claude-haiku-5-5`. If a partner asks about another cloud, check the ID before reusing our configuration.

**Read two Anthropic publications.** The Claude Haiku 5.5 system card covers safety evaluations and deployment decisions. Separately, Anthropic posts the system prompt that the model uses on claude.ai and the Claude apps. A third resource, the guide on prompting Claude Haiku 5.5, explains behavioral differences and prompting patterns for this model.

**Note the dates.** Claude Haiku 5.5 launched October 7, 2026, is marked Active (latest), and will stay in service until at least October 7, 2027. Its reliable knowledge cutoff is Jun 2026, the date through which its knowledge is most extensive and reliable.

**Respect the request conventions.** Pull requests that add `temperature`, `top_p` or `top_k` to Claude Haiku 5.5 calls get sent back, since those parameters should be omitted for this model. When extraction seems to need more or less reasoning, change `effort`. Adaptive thinking is already enabled by default, meaning that the model chooses when and how much to think, and `effort` is how we steer that depth.